Prompt length predicts the cost of a Claude app poorly. Text that is longer but inert, meaning that it triggers no action, was measured as nearly free on benchmark evals. That finding carries a condition: the text has to be cached. Cost scales instead with the extra actions that a prompt sets off, such as additional tool rounds, so two cached prompts of similar size can differ in cost according to the work they cause.